Availability of 99.99%, held while processing thousands of messages every hour, is what Anthropic's guide "Building Effective AI Agents" reported for one set of Claude-powered customer support agents. Uptime of that kind was described as critical, since the customers being served need to reach their funds at all times. The company that built the agentic support systems was Coinbase, the cryptocurrency exchange, whose quarterly trading volume the guide put at $226 billion.